**I already pay for Copilot Money. I'm guessing the Claude connector is bundled in and isn't a separate add-on?**

Your guess is correct. Copilot Money states on its Claude marketplace listing that the connector is included with a Copilot Money subscription at no extra cost. The connector is the integration that lets Claude answer questions from your Copilot Money data, such as spending, budgets, or net worth trends. If you hold a subscription, there is no additional charge from Copilot Money for using it.